An architecture firm has a drawing-review assistant on a self-hosted Claude Managed Agents server, and both employees and contractors sign in, each through a different identity provider. The developer wants to read the logs and tell which provider a line concerns, and to see which one a resource's creator came through.

Each OpenID Connect issuer that the server trusts is an entry of `auth.issuers` in the YAML settings file, and every entry has a required `name` field. The server uses that value as the issuer's label in log lines. It also records the name as part of the creator of each resource.

```yaml
auth:
  issuers:
    - name: employees
      issuer_url: https://staff.example.com
      audiences: [drawing-review]
      roles:
        - group: architects
          role: developer
    - name: contractors
      issuer_url: https://partners.example.com
      audiences: [drawing-review]
      roles:
        - group: reviewers
          role: user
```

Here the labels `employees` and `contractors` separate the two providers in both places.